Moving chat history from another vendor into Zoom involves migrating channels, their members, the messages, the reactions on those messages, and 1:1 conversation or channel operations. The classic OAuth scope for those five APIs is `chat_migration:write:admin`. Looking up the migrated Zoom user IDs and migrated Zoom channel IDs is a separate pair of APIs, associated with `chat_migration:read:admin`. The oauth skill of the Zoom plugin for Claude, in the anthropics/knowledge-work-plugins repository, gives this split in its `classic-scopes.md` reference.